**`ResultMetaObject` in MCP 2026-07-28**

`ResultMetaObject` extends `MetaObject`, the Model Context Protocol (MCP) type for the contents of a `_meta` field, with result-specific fields. In version 2026-07-28 it names one key, the optional `"io.modelcontextprotocol/serverInfo"`, and permits additional keys. All key naming rules from `MetaObject` apply to it.

```typescript
interface ResultMetaObject {
  "io.modelcontextprotocol/serverInfo"?: Implementation;
  [key: string]: unknown;
}
```